Finding the id of a message that is streaming from the Claude API over raw HTTP only takes the first Server-Sent Event. Its JSON payload nests the metadata under a `message` key, so the id sits at `message.id`:

```
data: {"type":"message_start","message":{"id":"msg_...","type":"message",...}}
```

The event that delivers this metadata is `message_start`, and a stream sends it a single time, ahead of the content events.